# Worked example: a solo practitioner tunes the litigation-legal plugin

This hypothetical follows a solo lawyer through the `cold-start-interview` skill of the litigation-legal plugin, from Anthropic's claude-for-legal repository. The skill writes a practice profile, a file holding the lawyer's interview answers.

**Step 1: an unanswered question.** Asked for a threshold she has never set, she says, "I don't have that yet." The skill instructs Claude to note this and move on without arguing. It also directs Claude to leave `[PLACEHOLDER]` there, since an honest gap is better than an invented threshold.

**Step 2: citations.** Before her first matter she is told to connect a research tool. With none connected, Claude is to flag every citation as unverified. With one, it is to verify citations against a current database. She works in Claude Code, so she authorizes the tool when a skill prompts her. In Cowork she would use Settings → Connectors.

**Step 3: an output that feels wrong.** Her first demand letter seems off. The skill says solo practitioners most often adjust two things: the fee structure (contingency percentage or hourly rate) and the side default (plaintiff or defense). A wrong default there skews every demand-letter and chronology output. She finds her side default set to defense, though she represents plaintiffs.

**Step 4: the fix.** She re-interviews only that part of the profile:

```
/cold-start-interview --redo <section>
```

For later changes she can use plain requests such as "update my playbook to prefer X" or "change my escalation threshold to Y", which the relevant skill is meant to write for her.